Where the encrypted copies of a workspace's prompts and responses end up matters for its status. If Anthropic holds those copies, called Sealed Safety Data, as it does for a workspace on Anthropic-managed storage, the workspace is outside the arrangement. Inside it, the copies land in a bucket in the organization's own cloud account, and Anthropic retains neither prompts nor responses. This Zero Data Retention (ZDR) offering for eligible organizations using Claude's most capable models is Enterprise Frontier Safeguards (EFS), released in beta on November 23, 2026.